**`user.interrupt` latency: model responses versus tool calls**

`user.interrupt`, the Claude Managed Agents (beta) event for stopping an agent while it runs, takes effect at a speed that depends on the agent's current activity. If a model response is in progress, that response stops immediately. If tool calls are running, applying the interrupt can take longer. A client should therefore allow for a delay whenever the agent might be executing tools, since the session stays `running` until the interrupt is applied.